A ski resort's conditions-report agent builds its conversation list in three different helper functions, and the developer has lost track of which entry should come first when a check-in request is due.

Anthropic's Python example for the Claude API follows one sequence per step: the assistant message with all of `response.content`, then a user message holding the `tool_result` blocks, and last, if due, the reminder. The reminder is a turn-scoped system message (beta `mid-conversation-system-clear-at-2026-08-21`), an instruction lasting until the next user message.

```python
messages.append({"role": "assistant", "content": response.content})
# build results from the tool_use blocks
if response.stop_reason != "tool_use":
    break
messages.append({"role": "user", "content": results})
if quiet_steps >= QUIET_LIMIT and reminders < MAX_REMINDERS:
    messages.append(
        {"role": "system", "content": REMINDER, "clear_at": "next_user_message"}
    )
```

When the stop reason is anything other than `tool_use`, the loop ends with the assistant message as the last one added.